`pypdf` makes a clear example of how an Agent Skill should declare a dependency in its instructions for Claude. The good pattern names the package, gives the install command and then shows the usage:

````markdown
Install required package: `pip install pypdf`

Then use it:
```python
from pypdf import PdfReader
reader = PdfReader("file.pdf")
```
````

The bad pattern is "Use the pdf library to process the file," which assumes installation. One platform caveat applies: claude.ai can install packages from PyPI, but the Claude API has no network access and no runtime package installation.